**One check before the migration weekend**

An insurance-quoting startup on Claude Enterprise will rewrite its billing scripts over a weekend with Claude's help. The tech lead wants the transcripts of the team's local sessions afterward, to turn the best ones into a how-to guide, and has put "fetch transcripts" on Monday's task list.

A step belongs on Friday's list as well. Local session transcript capture for Claude Enterprise organizations depends on the Compliance API being on. While it is off, transcript content isn't captured, and it can't be retrieved later. Turning the Compliance API on Monday would start capture from Monday only.

Before work begins, an owner should confirm that the **Compliance API** toggle is on. On Monday, the lead uses a Compliance Access Key with the scope `read:compliance_user_data` to list the sessions that users ran and retrieve their transcripts.